To find Zoom Rooms that have no Zoom Phone assignment, an integration sends `GET /phone/rooms/unassigned`, which the Zoom Phone API calls `listUnassignedZoomRooms`. To bring a room into Zoom Phone, it sends `POST /phone/rooms`, the operation `addZoomRoom`. Rooms that are under a Zoom Phone license come back from `GET /phone/rooms`, named `listZoomRooms`. The Zoom plugin's rest-api skill in the anthropics/knowledge-work-plugins repository inventories these calls against the base URL below.

```
https://api.zoom.us/v2
```